A graduate student has a long report in PDF form and wants the words of each page available in Python. As a first check, she would like to see how many characters each page yields.

pypdfium2, a Python binding for Chromium's PDFium library, extracts text in two steps. First, `page.get_textpage()` returns a text page object for the page. Then `get_text_range()` is called on that object to get the text. The call belongs to the text page, which is why the first step is needed. Anthropic's PDF skill reference, `skills/pdf/REFERENCE.md` in anthropics/skills, gives this example:

```python
import pypdfium2 as pdfium

pdf = pdfium.PdfDocument("document.pdf")
for i, page in enumerate(pdf):
    textpage = page.get_textpage()
    text = textpage.get_text_range()
    print(f"Page {i+1} text length: {len(text)} chars")
```

The loop prints one line per page with the character count she wants.